**Asking three times and keeping the majority answer**

An application sends the same question repeatedly to its tutoring agent on Claude Managed Agents (beta) and keeps whichever answer wins. Every question now costs a multiple of what it did, and high stakes on accuracy do not change the advice against this design for agents that solve problems one at a time. The pattern is a client-side second pass, a term that covers any re-check loop, additional session or additional model call that checks an answer, votes on it or requests a new one.